**Q: Can Claude's Google Sheets plugin find a spreadsheet by its name, or make a new one?**

Those two tasks need a second connection. With the Google Sheets plugin from the Claude marketplace, Claude works on spreadsheets that you link to. To have Claude find spreadsheets by name or create new ones, connect Google Drive as well. In practice, if you give Claude a link to an existing sheet, the Google Sheets plugin handles reading, analyzing, and updating it. If you would rather refer to a sheet by its title, or you want a fresh spreadsheet created, add the Google Drive connection alongside Google Sheets.